**`order_by` on the cost endpoint and the fields it ranks**

`order_by` on `GET /v1/organizations/analytics/cost`, in Claude Platform's beta Usage and Cost Analytics API, accepts three values. `amount`, the default, ranks rows by the cost after discounts; that figure is computed before any credits are applied. `list_amount` ranks them by what the same usage costs at list prices. `time` arranges rows by time bucket. The first two values are also the names of fields in each row's `cost` object.